**Q: Beginner question. With a thinking budget on, how do I print the reasoning separately from the reply in the Anthropic Python SDK?**

Walk through `response.content` and check each block's `type`. A `"thinking"` block holds the reasoning in `block.thinking`, and a `"text"` block holds the reply in `block.text`. This example uses extended thinking, the deprecated budget-based mode, on Claude Haiku 4.5 through the Messages API:

```python
import anthropic

client = anthropic.Anthropic()
prompt = "Is 391 a prime number? Explain."

response = client.messages.create(
    model="claude-haiku-4-5",
    max_tokens=16000,
    thinking={"type": "enabled", "budget_tokens": 10000},
    messages=[{"role": "user", "content": prompt}],
)

for block in response.content:
    if block.type == "thinking":
        print("Reasoning:", block.thinking)
    elif block.type == "text":
        print("Reply:", block.text)
```

The 10,000-token budget sits below `max_tokens`, as required. Claude 4.7 and later models return a 400 error for this `thinking` value.